The literal placeholder string can travel all the way to an external API from a Claude Managed Agents sandbox. The placeholder is the opaque value that stands in for a vaulted environment-variable secret. It passes through untouched, not replaced and not removed, when the client writes it into a part of the request where substitution is turned off. Whether the header or the body counts as turned off is decided by the credential's `injection_location` setting, whose `header` and `body` fields are booleans.